To find out which Claude Code managed settings mode an organization has, and what its RBAC Group order is, a caller sends one read request to the beta organization section of the Claude API. Both values are retrieved by the same endpoint, which uses the `GET` method:

```
GET /v1/organizations/claude_code/managed_settings/configuration
```

The API reference names this endpoint Get Claude Code Managed Settings Configuration.